A backend engineer typed one short request into Claude Code, and it set off subagents and follow-up notifications. In his usage report, that single request ranks among the most expensive, and he wonders whether he should add the subagent work on top to get its full cost in tokens.

He should not. In Anthropic's session-report skill, from the anthropics/claude-plugins-official repository, the analyzer `analyze-sessions.mjs` produces a JSON section called `top_prompts`. That section already includes subagent tokens, so they are part of the figure shown for the prompt. It also rolls task-notification continuations into the originating prompt, so those continuations are counted under the request that started them. Adding subagent tokens again would count them twice.